**Session details on `IZoomVideoSDKSession`**

`IZoomVideoSDKSession` is the session object of the Zoom Video SDK for Linux, and besides users it exposes details about the session itself. The Zoom plugin's video-sdk skill lists four getters for them: `getSessionName()`, `getSessionID()`, `getSessionPassword()` and `getSessionHost()`. Its example stores each result in a `const char*`.

```cpp
const char* sessionName = session->getSessionName();
const char* sessionID = session->getSessionID();
const char* sessionPassword = session->getSessionPassword();
const char* sessionHost = session->getSessionHost();
```